**The `charts/tunnel` OCI reference in an MCP tunnel correction**

`oci://us-docker.pkg.dev/anthropic-public-registry/charts/tunnel:<chart-version>@<chart-digest>` is the chart that `helm upgrade` targets when it deploys a corrected domain or ID on a Claude Enterprise MCP tunnel with a setup-issued server certificate. Fill both placeholders with the version and digest you recorded. Prepare the command before you remove the stored domain, and run it immediately afterward. Argo CD installs use a full sync instead.

```bash
helm upgrade mcp-tunnel \
  oci://us-docker.pkg.dev/anthropic-public-registry/charts/tunnel:<chart-version>@<chart-digest> \
  -n mcp-tunnel \
  -f values.yaml --set setup.force=true &&
  kubectl -n mcp-tunnel rollout status deployment/mcp-tunnel &&
  kubectl -n mcp-tunnel get pods -l app.kubernetes.io/component=gateway
```